Seeing the word "legacy" beside the model behind her public library's reading-recommendation widget, a developer wonders whether it will stop answering this week.

Legacy does not mean retired. Claude Opus 4.7 carries the status "Active (legacy)" and remains available. It came out on April 16, 2026, and its retirement is set for not sooner than April 16, 2027. That date is a lower bound, so the actual retirement could fall on it or later, but not before.

The widget can keep sending requests to `claude-opus-4-7` for now. Anthropic does advise developers on Claude Opus 4.7 to consider migrating to Claude Opus 5.6, the current Opus model, and it publishes a migration guide covering what changes between the two. She can plan that move as ordinary scheduled work.